`read:compliance_activities` is what a key must carry to read organization-wide activity events from the Activity Feed of Anthropic's Compliance API, at `GET /v1/compliance/activities`. Any key that has the scope works. That can be a Compliance Access Key (`sk-ant-api01-...`) created in claude.ai or a Console Admin API key (`sk-ant-admin01-...`) created in the Claude Console, whose scopes depend on when it was created. Claude API keys and Analytics API keys don't work with the Compliance API.